A new sales hire installs Anthropic's productivity plugin and immediately asks for a refresh of his task list, although he has not yet created a list or taught Claude anything about his accounts. There is nothing to refresh.

The plugin's `update` skill accounts for this in its first step, "Load Current State". It tells Claude to begin by reading `TASKS.md`, the markdown task list, and the `memory/` directory, part of the plugin's workplace memory. Later steps compare outside tasks against `TASKS.md` and check task wording against memory, so they work from what is loaded here. If the file and directory don't exist, the skill has Claude suggest `/productivity:start` first, the command that initializes tasks and memory and opens the dashboard. The order for him is:

```bash
/productivity:start
/productivity:update
```